**Building a two-command terminal tool for the Claude Files API in TypeScript**

The tool below has an `ls` command that prints stored files and a `get` command that saves one file's content. It uses `@anthropic-ai/sdk` 0.119.0 or later, where `client.files` needs no beta header. It won't work against Amazon Bedrock or Google Vertex AI, which lack the Files API.

```typescript
import Anthropic from "@anthropic-ai/sdk";
import fs from "fs";

const client = new Anthropic();
const [command, fileId, outPath] = process.argv.slice(2);

if (command === "ls") {
  for await (const f of client.files.list()) {
    console.log(`${f.id}: ${f.filename} (${f.size_bytes} bytes)`);
  }
} else if (command === "get") {
  const response = await client.files.download(fileId);
  const content = Buffer.from(await response.arrayBuffer());
  await fs.promises.writeFile(outPath, content);
}
```

The two commands work as a pair. `get` needs a file ID, the string that identifies a stored file, and a user who doesn't have it runs `ls` first. Each printed line puts `f.id` beside `f.filename`, so the user finds the name and copies the ID. Running `ls` is free. The same ID string is accepted by `client.files.retrieveMetadata` and `client.files.delete`, should the tool gain more commands.

Inside `get`, the first `await` produces only a response object, and the second, on `arrayBuffer()`, produces the bytes. The code wraps them in a Node.js `Buffer` and writes them to `outPath`. The destination is the caller's choice, so a user can pass `output.txt` or any other path.